When RBS type signatures describe a Claude API message in Ruby SDK v2 (API version `2026-10-21`), typing the value as `Anthropic::MessageParam` leaves it without `role` and `content`. An alias solves this. Its meaning shifted in v2, from a message's hash form to the union of the three role classes, namely `UserMessageParam`, `AssistantMessageParam`, and `SystemMessageParam`. The alias and its beta counterpart are:

```text
Anthropic::Models::message_param
Anthropic::Models::Beta::beta_message_param
```